**Not linked status on the Claude Git providers page**

**Not linked** can appear for an allowed GitHub account on the Git providers page of a Claude Team or Enterprise organization. The fix is to ask someone who owns that account on GitHub to link it, through an Owner connection (started from the Git providers page) or a member connection (a member signing in with GitHub). For a member connection, that person installs the Claude GitHub App on the account first, from github.com/apps/claude/installations/new.